Does coverage reach all of a workspace's requests or just some? It reaches all of them, provided the workspace has the feature on. A customer-managed key works at the same level: you don't have to use one, and when you do, it encrypts that workspace's data. This workspace-wide scope is how Enterprise Frontier Safeguards (EFS) operates, including when a company offers it in beta to the customers it serves with Claude.